The channel binding rule for self-hosted Claude Managed Agents concerns one setting in a database connection string: `channel_binding=require`. Whether it must go depends on how the login authenticates. If the login uses a token, or any method besides a SCRAM password, delete the setting from the string. An upgraded server starts only if its strings follow this rule, and the release that you upgrade from makes no difference.